**A reviewer clicks "Reject" on a pending tool call. What exactly do I send to Claude Managed Agents, and does the field naming change in Java or C#?**

Send a `user.tool_confirmation` event carrying the tool call's event ID and a `result` of `"deny"`. Approval is the same event with `"allow"`. In Python:

```python
client.beta.sessions.events.send(
    session.id,
    events=[
        {
            "type": "user.tool_confirmation",
            "tool_use_id": event.id,
            "result": "deny",
        },
    ],
)
```

Here `event` is the tool call event that is waiting for confirmation. The spelling does vary across SDKs for Claude Managed Agents, which is in beta. The ID field is `toolUseId` in Java, `toolUseID` in PHP, and `ToolUseID` in C# and Go. C# and Go also capitalize the result field as `Result`.